**Sending an email invitation from a Claude artifact's "Share" menu**

Email invitations are in beta on Pro, Max, Ultra, Team and Enterprise plans. To send one:

1. Open the artifact and click "Share."
2. Type the address in the top field, labeled "Add people," or "Invite people by email" on Pro, Max and Ultra.
3. Select the Invite option showing that address.
4. Under "Their access," choose "Viewer," "Commenter," or "Editor."
5. Click "Invite."

On Team and Enterprise, an address belonging to someone in your own organization adds that person directly, with no invitation.